**Q: What OAuth settings must be in place before my Claude Linked billing app can be published? Homepage is `https://www.example.com`.**

Check two things. First, set up client authentication: the app can't be published without it. Second, look at the redirect URIs. In the Claude Platform OAuth beta, each one must be on the homepage's hostname with any leading `www.` dropped, or on a subdomain of it. For you, `example.com` and `auth.example.com` both pass.

The domain rules make exceptions. Redirect URIs on `localhost`, `127.0.0.1`, or `[::1]` can sit outside the homepage's domain. Other redirect URIs can too, if domains your organization has already proven cover the homepage and every non-local redirect URI.